Matching ad campaigns to CRM contacts by UTM campaign (the campaign tag in a tracked link) lets a Claude user see, campaign by campaign, what a lead, an opportunity and a won deal each cost. The Windsor.ai for CRM & Pipeline plugin delivers all three costs with one command, whose name mentions only the first:

```
/cost-per-lead
```